**Dividing token duties between back end and sandbox**

When an agent runs for a single customer, the work splits in two. The back end keeps the refresh token, exchanges it for new tokens, and passes along each fresh access token. The sandbox calls Claude with that access token and never holds a refresh token or a credential belonging to a different customer. This arrangement is how Linked billing (Claude Platform OAuth, beta) handles sandboxed agents. It has required reading first, with your Anthropic account team answering questions: section 4.1(b) of the Linked Billing Beta Terms.